Dana runs a bakery with a catering side. She asked Claude for a growth check one Monday, liked the result, and wondered whether she would have to remember to ask every week. The marketing-monday skill in Anthropic's Small Business plugin, which produces a weekly growth briefing, handles this with a single offer. After the brief, the skill tells Claude to offer to run it weekly and to ask only once. If Dana says yes, Claude sets the schedule and confirms the day and time with her. If she says no, or simply doesn't answer, Claude moves on and does not raise the question again in the same run. The cadence is one of the skill's approval gates: it is set only on an explicit yes, so silence never turns into a recurring schedule.